**Worked example: three Ruby scripts that reach Claude through AWS, and what each installs**

A data team maintains three small scripts, each built on the Anthropic Ruby SDK and each aimed at a different AWS route to Claude. The task is to pick a class and gems for each.

**Script A calls the `InvokeModel` API on Amazon Bedrock.** That API lives on the `bedrock-runtime` endpoint, and the class for it is `Anthropic::BedrockClient`. Its required gem echoes the endpoint's name:

```bash
bundle add anthropic
bundle add aws-sdk-bedrockruntime
```

**Script B targets Bedrock's `bedrock-mantle` endpoint.** The endpoint decides the class again, so this script uses `Anthropic::BedrockMantleClient`. Copying the dependencies of Script A would be a mistake, because this class requires `aws-sdk-core`:

```bash
bundle add anthropic
bundle add aws-sdk-core
```

**Script C uses Claude Platform on AWS.** This offering is distinct from Bedrock, and its class is `Anthropic::AWSClient`, available in beta. The class is part of the main `anthropic` gem and needs `aws-sdk-core`, so the install commands match those of Script B. The script must also identify a workspace. The team can set `ANTHROPIC_AWS_WORKSPACE_ID` in the environment, or pass the ID directly:

```ruby
anthropic = Anthropic::AWSClient.new(workspace_id: workspace_id)
```

**A fourth script, proposed later.** A colleague wants Claude Models on Google Cloud (Anthropic managed). The pattern resembles Script C: `Anthropic::GoogleCloudClient` is in beta, ships in the main gem and accepts `workspace_id:`. Its variable is `ANTHROPIC_GOOGLE_CLOUD_WORKSPACE_ID`, and its extra gem is `googleauth`, which `Anthropic::VertexClient` also requires.